The organization spend limit in Claude Enterprise sets the cap on what the entire organization can spend. Once total usage reaches it, usage stops for every member, and it stays stopped until an Owner or Primary Owner raises the limit or the next billing period begins. Alerts go out when spend hits 75% and again at 90% of the limit. The control applies to Enterprise organizations on usage-based billing, and usage can run slightly over a spend limit before it pauses.